An invoice-processing service running on Claude Opus 4.5 has long nudged the model toward JSON by ending `messages` with an `assistant` message containing `{`. The team then adds a schema to make the fields dependable and leaves the old trick in place. The Claude API now answers with a 400 error.

The two techniques conflict. The trailing `assistant` message is a prefill, text that Claude continues, and the schema is set through structured outputs in `output_config.format`. On Claude 4.5 and earlier models, a Messages API request that carries both is rejected.

Since the goal is JSON that matches a schema, the team should keep `output_config.format`, delete the prefill, and let a `user` message close out `messages`. Structured outputs make the response follow the schema, which was the job the opening brace only approximated.